**Q: My eval runs are stored in a folder layout that looks nothing like the hillclimb examples. Does the report renderer have to understand my layout?**

No. The hillclimb eval report tooling splits the work in two. An adapter reads whatever your run directory looks like, and a renderer produces `report.html`. The single handoff between them is `state.json`.

```
run directory -> adapter -> state.json -> renderer -> report.html
```

Knowledge of your folder layout therefore belongs in the adapter. The adapter's job is to turn your files into a state that follows the hillclimb v2 schema, and the renderer works from that state to build the report.